Infrastructure as Code (IaC) and GitOps are two modern development practices named in Anthropic's Code Modernization Playbook, and the playbook assigns each a distinct benefit. IaC, it says, ensures consistent environments from development through production. GitOps practices provide changes that are auditable and reversible, and this applies to both code and infrastructure.